Step 4 of the skill in Anthropic's single-agent-loop-kit, "Keep a subagent, called as a tool", lists three per-call costs that remain once the main agent calls a subagent as a tool. Each call still hands back a summary, and summaries lose detail. Each call is a nested model loop, which adds latency. And the structured result is usually larger than the summary it replaces, with the main agent reading all of it.